`user:read:presence_status` and `user:update:presence_status`, the granular OAuth scopes for getting and updating a Zoom user's presence status, are listed only unsuffixed or with `:admin`, with no `:master` variant. The scopes reference in the partner-built Zoom plugin for Claude (anthropics/knowledge-work-plugins) shows the same limit for, among others, `user:read:email` (check a user email), `user:read:pm_room` (check a user's PM room), and the collaboration device scopes `user:read:list_collaboration_devices` and `user:read:collaboration_device`.